**Briefing: which steps of a fold need another eval run**

In Anthropic's single-agent-loop-kit, a fold replaces a subagent with a skill and tools in the main agent. The agent running the fold recommends outcomes, and the person makes the call. This briefing sorts the follow-up work by whether it calls for a new run.

**The skill check is paid and announced early.** Rerunning the folded domain's tasks without the skill costs a run, so it is included when the size of the fold is first stated. A switch hides the skill, which means no code change is needed; `templates/skill_loader.py` has one.

**The full eval without the skill needs its own approval.** Removing a skill changes the prompt that every task sees, yet the check has covered only that domain's tasks. Running the whole eval that way is a further paid run that no earlier yes covers. It goes to the person at the check-in, together with its estimate.

**An unclear result calls for more reps.** The kit calls a result unclear when the fold is worse by a single rep on a task it should not touch and the trace shows no cause. The recommendation follows "When a result is unclear" in `SKILL.md`.

**Deleting the subagent needs no run.** When a fold holds and the person agrees to keep it, the subagent and its prompt are deleted. The route left the router when the fold was wired in, so no model could reach that code.

**The next item comes with a number.** Under Recommend, the check-in names the next worklist item and gives its token estimate from the baseline, produced by `estimate.py` and shown beside what this run used.